Following a colleague's instructions, Rashid opens the Slack settings for Claude expecting an on/off switch. Instead he finds a dropdown named **Members** with three options.

This is the earlier Claude Tag control. The **Access** group, on the **Advanced** tab of **Claude's access > Channels > Slack**, keeps the dropdown while the organization's stored choice matches neither state of the access toggle. Two cases cause it: an Enterprise organization that previously chose **Open to any organization member**, now marked deprecated, and a Team organization still restricted by role from an earlier Enterprise plan.

Rashid, as an Owner, should switch to one of the toggle's two states. The dropdown is then replaced by the toggle, labeled **Restrict to roles with Claude Tag access** on Enterprise or **Restrict to your organization** on Team, and the deprecated option is no longer offered.